For a desktop integration, or for a tool that lives on a person's own machine, the fitting kind of server is one that runs on that same device. In the Model Context Protocol (MCP), the open standard that Claude's connectors use, this kind is named a local MCP server. It is one of two server types, the second being the internet-hosted remote MCP server.